# Meeting minutes: scoping a move from Claude Opus 5.5 to Claude Fable 5.2

**Item 1: How much needs review?** The proposal to change only the model name was rejected. Claude Fable 5.2 differs in behavior from earlier models, and the team's system prompt, skills, and harness were all designed for Claude Opus 5.5. The same review would apply had they been written for Claude Fable 5.1.

**Item 2: Review agenda.** The team adopted the topics of Anthropic's prompting patterns for Claude Fable 5.2 and Claude Mythos 5.2: effort, early stopping, approvals, code ownership, progress updates, subagents, caution that builds up, prompts and harnesses designed for earlier models, final reports, and refusals.

**Item 3: What to watch during the pilot.**
- If agents seek unneeded approvals or hold routine work, the remedy is to keep caution from piling up.
- Operations staff read the agent's handoffs after long tasks, so reports must be made easy to follow.
- Any request that returns `stop_reason: "refusal"` is handled under safeguard refusals.

**Item 4: Effort.** Effort is the setting that drives thinking, tool calls, turn time, and token use. The value tuned on Claude Opus 5.5 will not be carried over, and the sweep will be rerun on the team's own evals. It starts at `high`, where Claude Fable 5.2 delivers most of its capability gain, and steps down to `medium` wherever results hold. Members noted that gains above `high` are uneven and depend on the task.

**Item 5: Include `low`?** Agreed for the coding tasks. On coding evaluations, Claude Fable 5.2 at `low` outperforms past models at `low`, and Anthropic's testing put it close to Claude Fable 5.1 running at higher effort.